**`limit` and `page` in the Claude for Government Analytics API**

`limit` sets how many rows a page of the Analytics API (beta) holds, from 1 to 1000, with 1000 as the default. `page` takes the `next_page` value returned with the page before. Alongside the `data` array of rows, every response includes `has_more`, `next_page`, and `data_refreshed_at`, the time the figures run up to. These are their values in a response with no rows remaining:

```json
{
  "has_more": false,
  "next_page": null,
  "data_refreshed_at": "2026-11-07T04:00:00Z"
}
```